A support-desk developer wants the priority on new tickets limited to low, normal, or urgent. So far she has only listed those words in her tool's description. A custom tool in the Claude Agent SDK can state the limit in its input schema, the declaration of the arguments that the tool accepts, by using an enum. In TypeScript, where the schema is written with Zod, she uses `z.enum()`:

```typescript
{
  priority: z.enum(["low", "normal", "urgent"]).describe("Ticket priority")
}
```

Python needs a different form. The simple dict schema that maps names to types, like `{"priority": str}`, doesn't support enums. She has to pass a full JSON Schema dict to the `@tool` decorator instead, with an `"enum"` constraint on the property:

```python
{
    "type": "object",
    "properties": {
        "priority": {"type": "string", "enum": ["low", "normal", "urgent"]}
    },
    "required": ["priority"],
}
```